Before deleting lines from a Claude agent's prompt to save money, a developer needs to know which lines the model follows. Transcripts already on hand can answer that. If an instruction asks for a plan file, count the plan-file writes; if it asks for a suite run per edit, count those runs. Forced reasoning blocks, capped or repeated reads and narration phrases get tallied the same way. This pre-edit tally of demanded artifacts is called an engagement census.